**Which part of the AWS `gateway.yaml` depends on the identity provider**

An issuer of `https://login.microsoftonline.com/<tenant-id>/v2.0`, no `userinfo_fallback` key and no `groups` scope: those three differences turn the Okta configuration in Anthropic's Claude apps gateway AWS example into one for Microsoft Entra ID. All three fall inside `oidc`, the OpenID Connect sign-in block, which is the single Okta-specific part of that `gateway.yaml`. The configuration is a working sample to adapt rather than a supported production deployment.

```yaml
issuer: https://login.microsoftonline.com/<tenant-id>/v2.0
```